**Putting a spending ceiling on a Claude Agent SDK query**

A query has no spend limit unless the developer sets one. Subagents, which are agent instances spawned for subtasks, make their own API requests, so a useful ceiling has to include them. The SDK's cap does, since it tallies what the call spends with subagent requests counted in. It is a query option and not an environment variable, named `max_budget_usd` in Python and `maxBudgetUsd` in TypeScript. A $5 cap in TypeScript reads:

```typescript
options: {
  maxBudgetUsd: 5,
},
```

The behavior given here is for Python SDK v0.2.127 and TypeScript SDK v0.3.219 onward.